The claude-api skill's `/claude-api latency-optimize` workflow reports three things together for a Claude API application: seconds, quality and cost. A latency figure is not presented apart from its effect on answers and on dollars. When a result depends on paying more, the report places beside it what the changes that add no cost deliver on their own, so both outcomes are visible at once.